**Q: Hi! We have an elderly SFTP server and an internal HTTPS server that Claude talks to during Cowork tasks. Neither is a hosted Git service. How do we get ready for the January 2027 encryption change?**

Check each server, and update it if it supports only finite field Diffie-Hellman key exchange or DSA keys. Starting January 4, 2027, shell commands in a Cowork task might not connect to servers limited to those.

Switching to `https://` URLs is the fix for repositories on Azure DevOps or AWS CodeCommit. For other servers, including SSH, SFTP and HTTPS servers, the work happens on the server itself. If you change an SSH server's settings, run `sshd -t` before the restart, since it won't start with settings it doesn't support.